**Reading and writing Zoom Phone call handling settings**

To read an extension's call handling settings in Zoom Phone, a request goes to a path without any setting type in it:

```
GET /phone/extension/{extensionId}/call_handling/settings
```

The two other methods need a `{settingType}` segment at the end of the path:

```
POST /phone/extension/{extensionId}/call_handling/settings/{settingType}
PATCH /phone/extension/{extensionId}/call_handling/settings/{settingType}
```

These three endpoints together make up what the phone skill reference of the Zoom Plugin, a partner-built plugin for Claude, calls the call handling endpoint family.